**Reference Briefing: Tools Listed for the Bonsai Plugin**

Bonsai appears among the plugins in the Claude marketplace (claude.com/marketplace/plugins/bonsai), where it offers freelancers and consultants CRM (client record keeping), proposals, contracts, time tracking and invoices. Its listing shows 24 named tools, the individual operations that the plugin makes available to Claude. Their prefixes sort them into three groups.

**Creation tools (13)**

```
create_comment
create_company
create_contact
create_deal
create_doc
create_invoice
create_invoice_item
create_note
create_note_link
create_project
create_project_budget
create_task
create_time_entry
```

**Deletion tools (6)**

```
destroy_invoice
destroy_invoice_item
destroy_note
destroy_note_link
destroy_project_budget
destroy_task
```

**Read tools (5)**

```
get_company
get_doc
get_note
get_task
list_board_groups
```

Several patterns are visible in the names. Deletion is marked with the prefix `destroy_`. Every one of the six deletion tools has a creation counterpart: invoices, invoice items, notes, note links, project budgets and tasks each appear under both prefixes. Among the read tools, four begin with `get_` and refer to a company, doc, note or task, while `list_board_groups` is the one shown with a `list_` prefix.

Notes and tasks appear in all three groups, as in `create_task`, `destroy_task` and `get_task`. Invoices and their line items have separately named tools, `create_invoice` and `create_invoice_item`, and projects and their budgets are split the same way, into `create_project` and `create_project_budget`.